**First week with the Python SDK. Where does a pinned MCP tool list come from? Do I write the schemas by hand?**

No, copy them from a response. With the MCP connector (beta) in the Claude Messages API, call `client.beta.messages.create` twice. The unpinned first call returns an `mcp_tool_listing` block, and the second puts its tools in the toolset.

```python
import anthropic

client = anthropic.Anthropic()

mcp_servers = [
    {
        "type": "url",
        "url": "https://example-server.modelcontextprotocol.io/sse",
        "name": "example-mcp",
        "authorization_token": "YOUR_TOKEN",
    },
]
messages = [{"role": "user", "content": "What tools do you have available?"}]

first = client.beta.messages.create(
    model="claude-opus-5-6",
    max_tokens=1024,
    betas=["mcp-client-2026-09-15"],
    mcp_servers=mcp_servers,
    tools=[{"type": "mcp_toolset", "mcp_server_name": "example-mcp"}],
    messages=messages,
)

listing = next(block for block in first.content if block.type == "mcp_tool_listing")

second = client.beta.messages.create(
    model="claude-opus-5-6",
    max_tokens=1024,
    betas=["mcp-client-2026-09-15"],
    mcp_servers=mcp_servers,
    tools=[
        {
            "type": "mcp_toolset",
            "mcp_server_name": "example-mcp",
            "tools": [
                {
                    "name": tool.name,
                    "description": tool.description,
                    "input_schema": tool.input_schema,
                }
                for tool in listing.tools
            ],
        },
    ],
    messages=messages,
)
```

`second` contains no `mcp_tool_listing` block, because the API uses your entries and doesn't ask the server.